The first set of roles for a partial Inference hooks trial in Claude Enterprise is chosen in a dialog box, which opens when **Inspect** is set to **Only selected roles**. From then on, the role selector beneath **Inspect** is where roles are added or dropped. Ending role scoping, so that the AI security server checks everyone again, deletes all excluded roles and disables **Only selected roles** once you confirm. The control for that is the **Limit by role** switch, turned off.